Responsibility for reviewing Safety Cases falls to your own team in a workspace on the beta Enterprise Frontier Safeguards (EFS) for Claude Models on Google Cloud (Anthropic managed). The shift begins with saving or creating the workspace with your bucket in the Claude Console. After it takes effect, new prompts and responses are no longer looked at by Anthropic's small, specialized team. The setting that the Console switches off, and that EFS never has on, is Anthropic Human Review.